**Any example of a good error message for an Agent Skill's validation script? Mine checks PDF field names in a plan file before Claude applies the changes.**

Here is one to model yours on:

```
Field 'signature_date' not found. Available fields: customer_name, order_total, signature_date_signed
```

The message does two jobs. It names the exact field that doesn't exist, `signature_date`, and it lists the valid fields, among which `signature_date_signed` is the close match. That gives Claude what it needs to fix the plan.

In general, make validation scripts verbose and their errors specific. In the plan-validate-execute pattern, where a script checks Claude's plan before execution, clear debugging depends on error messages that point to particular problems.